"Claude on Google Cloud: Monitoring and Securing Agents at Scale" is an on-demand webinar in the series "Build faster with Claude on Google Cloud". As its title states, it concerns monitoring and securing agents at scale. The series that hosts it comes from Anthropic and Google Cloud and is aimed at developers moving from prototype to production.